**A web-loaded chart library that won't render in a remote preview**

A chart that pulls its library from the web stays blank when its HTML file is previewed from an SSH or WSL session in Claude Desktop's Browser pane, even though scripts contained in the file execute. The sign of this case is a notice above the preview with no word about scripts, such as `Parts may be missing here`. To see the full page, open it in your own browser, where web content loads: select the notice's **Export** button, if it has one, and open the file it saves.